The Zoom Meeting SDK for Web has four prerequisites in the Zoom plugin's `zoom-meeting-sdk-web` skill. They are a Zoom app with Meeting SDK credentials from the Zoom Marketplace (marketplace.zoom.us), the SDK Key (Client ID) and Secret, a modern browser, and a backend auth endpoint for signature generation. The browsers named are Chrome, Firefox, Safari and Edge. For help with JWT/signature generation, the skill refers to the zoom-oauth skill.